To change reasoning depth or cost on Claude Opus 5.5, adjust effort, because switching thinking off is not an option. Sending `thinking: {"type": "disabled"}` fails with a 400 error at each level from `low` through `max`, since the model's adaptive thinking is permanently active. In the Python SDK, the control is the `output_config` argument of `client.messages.create`:

```python
output_config={"effort": "medium"}
```